Step 9.8, "Amounts", of the fictional Acme Insurance manual in the desk_agent eval (anthropics/claude-cookbooks) defines two figures. Gross indemnity is the vehicle amount before the deductible, plus payable towing, plus payable rental. Amount payable is the vehicle amount after the deductible, plus the same payable towing and payable rental. The vehicle amount comes from step 9.5: the adjusted repair cost, or the total loss figure when the car is a total loss.